**Design note: a responsive support assistant on the Claude API**

*Scope.* This note covers three choices for an interactive support assistant built with the Python `anthropic` library. The guidance it draws on comes from the evaluation data of the Claude Cookbook guide "Retrieval augmented generation", published July 2, 2024, and should be read as of that date.

*Model selection.* Latency is the delay before the user gets a response, and one key way to reduce it is to pick the Claude model that suits the use case's requirements. Claude models are not alike in capability or in performance characteristics. We will therefore list what the assistant has to do and choose the model that gives the best balance between speed and capability for that list.

*Delivery.* The assistant will stream its replies. We start a stream by calling `client.messages.stream()` and read the text by iterating over the `text_stream` attribute of the stream:

```python
for text in stream.text_stream:
    print(text)
```

Here `stream` is the stream that the call provides.

*Prompt leak protection.* A prompt leak is the exposure of the prompt's contents. Guarding against it has a cost, because protective measures make the prompt more complex, and added complexity can degrade the model's performance. Two factors are weighed for every proposed safeguard: the risk of a leak on one side, and the possible loss in performance on the other. A safeguard goes into the assistant's prompt only after we have considered both.